**A text-only turn sends no sync signal**

Consider a turn in which an agent on a self-hosted Claude Managed Agents server answers a question and changes nothing under `/mnt/session/outputs`. No outputs changed, so the server never reports that copying finished. Code that blocks until that report appears needs a cutoff, for example 5 minutes. The report is the `session.files_synced` event, a preview feature under the `self-hosted-files-2026-12-09` beta, and it follows only turns that changed outputs.